The Filesystem extension for Claude is described in its marketplace listing as useful for tasks such as file management, data processing and automation of repetitive tasks. It supports that work through a set of tools that Claude can use on the local filesystem. The listing names what those tools cover: navigating directories, reading file contents, writing new files and modifying existing ones.